# FAQ for front-end developers: rendering a stream that uses server-side fallback

Server-side fallback is a beta Claude Platform feature (header `server-side-fallback-2026-07-01`) in which the API retries a refused request on another model. These answers are for people who build the screen that shows the streamed reply.

**Will I have to clear the screen when another model takes over?**
No. The fallback model carries on from the words that have already streamed, so whatever the user has read so far stays in place and the new text follows it.

**Is there any case where displayed text has to go?**
One: a stream that ends with the stop reason `refusal`. Turning fallback on does not rule out a refusal. That stop reason means no model answered, so the text should be discarded.

**Can a single reply have two authors?**
Yes. The second model can step in after text has already arrived, so one response may hold writing from more than one model. An interface that labels or logs the author should treat the `fallback` content block as the marker for where the change happened.

**My renderer keys on content block indexes. What changes?**
The `fallback` block takes an index of its own. In the documented example, the interrupted block is index 0, the `fallback` block is index 1, and the continuation arrives in a new `text` block at index 2. A renderer that assumes all text lives at index 0 would miss the rest of the answer, and one that assumes index 1 holds text would find a block with no deltas.